**Vaults as the home of MCP server credentials**

A vault stores the credentials that Claude Managed Agents uses for MCP servers. An existing vault can be used, or `vaults.create()` makes a new one, and `vaults.credentials.create()` then adds the credential for each MCP server that the agent declares. The pairing between an MCP credential and its server is done by URL. These credentials also refresh automatically, and they are write-only once stored.